**`fallbacks` (beta Messages API body parameter)**

`fallbacks` is an opt-in, server-side retry in the beta Claude Messages API (`POST /v1/messages`). When the requested model declines for policy reasons, the request is retried on one or more substitute models. Entries are tried in order: if the first also declines, the second is tried, and so on. Some models don't support fallbacks, and on those models a list of fallback models returns a 400 error.

```json
{
  "fallbacks": [
    {"model": "<first substitute model>"},
    {"model": "<second substitute model>"}
  ]
}
```